**Model switches and worktrees that fail after a slow hook**

If a change of model does not go through in a Claude Agent SDK session after a hook callback ran past its time limit, Claude Code blocked it, since silence from a hook is not approval. That rule applies to the `PreModelSwitch` event. If instead the creation of a worktree ends in an error after a callback was cancelled for taking too long, the responsible event is `WorktreeCreate`.